A summarization job feeds a whole book to a Claude model, and the text is more than the model's context window can hold. The Claude API does not report this as a 413. Status 413 is for request size limits, and a context window overflow is classed as an invalid request. What the job receives is HTTP 400, type `invalid_request_error`, with the message `prompt is too long`. Code meant to detect the overflow should look for that 400 and that message.